Marta, a freelance web developer, wants to keep steering a refactor from her phone while she waits at the train station. Her laptop has just joined the station's flaky Wi-Fi. Claude Code's Remote Control fits this goal: it connects the Claude mobile app or claude.ai/code to a session that keeps running on her own machine. When she tries to start it, she sees "Couldn't verify Remote Control eligibility".

Claude Code shows that message when it could not reach the feature-flag service, which it consults to check whether Remote Control is enabled for the account. The typical causes are being offline or a proxy that blocks the request. Marta should retry once the laptop has working network access. If she wants details about the failure, she can run this in her shell:

```bash
claude doctor
```